Before putting student information into an AI tool, a teacher needs to check whether the district has approved that tool. If it isn't district-approved, it should not be used for anything that contains student information. Claude Academy's AI Fluency for K-12 Educators course gives the reason among the key takeaways of its lesson on ethics and responsible AI use: data protections like FERPA extend to AI tools, so working through AI does not set them aside.